**The `Cross-matter context:` flag when off**

`Cross-matter context:` is a flag in the practice-level CLAUDE.md of Anthropic's employment-legal plugin (claude-for-legal repository), and its default value is `off`. Each matter, or client engagement, has its own folder under `matters/`. While the flag is off, the matter-workspace skill instructs that a skill working in matter A never reads files in `matters/B/` for any other `B`. In the matter-workspace skill's words, "This is the confidentiality guarantee the setting exists to provide."